**Branding a Zoom webinar through the API**

Uploading wallpaper for a webinar is a POST to `wallpaper` under `/webinars/{webinarId}/branding`, and DELETE removes it. For a virtual background, the `virtual_backgrounds` sub-path takes POST to upload, PATCH to set the default and DELETE to delete. Name tags use `name_tags`, with POST to create, DELETE to delete, and PATCH on `name_tags/{nameTagId}` to update one. To read the session branding as a whole, the Zoom Meetings API offers `GET /webinars/{webinarId}/branding`, whose operation ID is `getWebinarBranding`, as recorded by the partner-built Zoom plugin in Anthropic's knowledge-work-plugins repository.